On a Saturday, a message reading "the gate system is down and nobody can get in" waited behind thirty routine questions at a self-storage chain. Its developer now wants Claude to pull serious messages out of the general queue, but "Important" is too vague a label.

For ticket routing with the Claude API, define user intent categories clearly, since Claude routes only as well as the categories are defined. Three example categories cover sensitive or urgent tickets:

* **Security concerns:** data privacy inquiries, suspicious activity reports, security feature assistance.
* **Compliance and legal:** regulatory compliance questions, terms of service inquiries, legal documentation requests.
* **Emergency support:** critical system failures, urgent security issues, time-sensitive problems.

The gate outage is a critical system failure under emergency support. A renter reporting an unfamiliar login falls under security concerns, and a question about the terms of service belongs to compliance and legal.